**Q: My understanding is that even after we turn on the Compliance API ourselves in Claude Console, we can't read chats, files, or projects through it unless we're on Claude Enterprise. Is that right?**

Yes, that's correct. Anthropic's changelog states that reading chats, files, and projects needs a Claude Enterprise organization. The self-serve switch in Claude Console lets admins of eligible standalone Claude API and Claude Platform on AWS organizations turn on the Compliance API without asking their Anthropic account team, but it doesn't remove that requirement. On the Claude API, a new Admin API key created after the Compliance API is on can read the Activity Feed. Chats, files, and projects are a different matter: the Compliance API reads those only for a Claude Enterprise organization.